Grabbing the screen needs no arguments, reasons a developer at an escape-room company whose agent has Claude rearrange bookings in desktop software. So should the capture method take any input parameter, and what type would it have?

It keeps the parameter. In the computer toolset (`BetaAbstractComputerToolset20260801`, in beta in the Python and TypeScript SDKs), four tools have no input fields: `screenshot`, `cursor_position`, `left_mouse_down` and `left_mouse_up`. Each still has an input type, found with all the others in `@anthropic-ai/sdk/resources/beta` for TypeScript or `anthropic.types.beta` for Python. The method takes the call context and the input like any other tool and simply has nothing to read from the input:

```typescript
protected override async screenshot(
  ctx: BetaToolsetCallContext,
  input: BetaComputerScreenshotInput
): Promise<BetaScreenshotResult> {
  return { data: await this.display.pngBase64(), mediaType: "image/png" };
}
```

`display` is the developer's own wrapper around the desktop, such as a VNC client. For `cursor_position`, the matching type is `BetaComputerCursorPositionInput`.